**Q: So here's my situation: I opened our Zoom Probe SDK diagnostics page, then plugged in a USB webcam, and it isn't detected. A teammate who uses a virtual camera sees nothing either. What should we look at?**

The order of events is the first thing to check in your case. Under "No media devices detected", the Zoom plugin's Probe SDK troubleshooting guide, in Anthropic's knowledge-work-plugins repository, says to check that external USB or Bluetooth devices are connected before page load. Your webcam was attached after the page loaded, so connect it first and then load the page. For your teammate, the guide says to check that virtual device drivers are installed and recognized by the browser. The symptom it ties these checks to is `requestMediaDevices` returning empty sets for mic, camera or speaker.